Grace, a customer success manager, already delegates work in Claude Cowork. Her next task starts on a web dashboard, and she assumes she must fetch the data herself and upload it before Cowork can begin.

She can skip that step by using Claude in Chrome, which lets Claude read, click and navigate web pages, from within Cowork. She describes the task in Cowork in ordinary language and includes the browser part, for example: "Open the customer health dashboard in Chrome, pull every account showing yellow or red..." followed by whatever she wants done with those accounts. Claude passes the browser steps to Claude in Chrome, takes the data back, and carries on with the rest of the job. If the dashboard requires authentication, Grace logs in once in her browser, as Claude can't sign in on her behalf.